**How to save your data from Dispatch in Claude Cowork**

Dispatch, a feature of Claude Cowork, was retired according to Anthropic's changelog entry of December 11, 2026. You can no longer send Dispatch messages, and scheduled tasks you created in Dispatch have stopped running on your computer. Your Dispatch memory and chats are not transferred automatically, so keeping them requires action from you.

1. **Go to the right computer.** Use the computer you used with Dispatch. That is where Anthropic directs you to find the save options.
2. **Open the settings.** In the Claude Desktop app, open Settings > Desktop app.
3. **Pick a way to keep the data.** Both options cover your Dispatch memory, chats, and task list, and both depend on your organization allowing them.
   - Download the data. This is offered on any plan.
   - Copy the data to a private project. This is offered on Pro, Max, and Ultra plans.
4. **Act within the window.** The save options exist for a limited time. Anthropic states that they stay for at least 30 days after your retirement notice appeared, so the count begins from your own notice.

If you are on a plan other than Pro, Max, or Ultra, the download is the option that applies to you, provided your organization permits it.